**Postmortem: the packing assistant that showed an empty reply**

*What users saw.* A packing assistant built on the Claude Messages API with `claude-opus-5-6` displayed nothing after the question "What should I pack for Lands End today?"

*What the code did.* It sent one request, searched the response for a `text` block, found none, and rendered a blank bubble. The logged response explained why:

```json
{
  "content": [
    { "type": "thinking", "thinking": "", "signature": "EosnCkYICxIMMb3L" },
    {
      "type": "tool_use",
      "id": "toolu_01T1x1fJ34qAmk2tNTrN7Up6",
      "name": "get_weather",
      "input": { "city": "San Francisco" }
    }
  ],
  "stop_reason": "tool_use"
}
```

*Cause.* The author assumed that one question means one request. A Messages API call receives a conversation and returns Claude's next message, and here the next message was a tool call. The `tool_use` block is that call: `type` marks it, `id` identifies it, `name` says which tool to run, and `input` supplies the arguments, in this case a value for the `city` property that `get_weather` requires. A `stop_reason` of `tool_use` means that Claude has stopped and another request, carrying the tool's result, has to follow. Assembling that request from the first response is the application's work.

*Fix.* The code now reads `stop_reason` before it renders anything. On `tool_use` it runs the tool and sends the follow-up request. On `end_turn` it ends the loop. The API has further stop reasons, so any other value takes a separate branch and is not treated as either case.

*Verification.* With the forecast "Morning fog, then sun. High of 64°F, wind 15 mph." returned to `claude-opus-5-6`, the second response arrived under a new message `id`, `msg_018gCsTGsXkYJVqYPxTgDHBU`. It held one `text` block, "Bring a windbreaker, sunglasses, and water.", and its `stop_reason` was `end_turn`.